FutureHouse, Garvan Institute, Bluenote and Biomni are the four organizations whose results appear in a playbook that Anthropic offers to life sciences teams. Going step by step, that playbook addresses how to govern AI, how to choose pilots and how to scale AI in regulated science. Its title is The Enterprise AI Transformation Guide for Life Sciences.